A backend developer named Tomás wants his travel-planning app to look things up online. He has started sketching a function that would catch Claude's request to search, run the query on his own server, and pass the findings back in a follow-up message.

He can drop that function. The web search tool in the Messages API is a server tool, which means it runs on Anthropic's infrastructure rather than on his. Tomás doesn't write a handler for it, and he doesn't send back a `tool_result`, the message that would carry a tool's output to Claude.

His part is one entry in the request's `tools` list:

```json
{"type": "web_search_20260209", "name": "web_search"}
```

The `type` picks the tool version, and the tool reference lists the current ones. Before relying on it, Tomás should confirm that his cloud platform offers web search, since not every one does.